**Matching tag requests to feed activities**

Ten requests that each add a value through the Claude Admin API's beta project tag endpoints leave ten activities in the Compliance API Activity Feed. The count can fall short when a request took effect despite returning a `503` error, as that change might go unrecorded. To tell the activities apart, read `type`: added values appear as `claude_project_tag_key_values_updated`, and tags set on or removed from a project appear as `claude_project_tags_updated`.